**Q: Can I shrink my input token bill by converting animated GIFs to a still PNG before sending them to Claude?**

Converting to a PNG of the first frame won't change the count. The Claude API uses only the first frame of an animated GIF, and the GIF and a PNG of that frame count as the same number of input tokens. Anthropic relied on this in its cache duration measurement, where the Claude Sonnet 5.5 runs received a first-frame PNG in place of the GIF used in the Claude Sonnet 5 runs. The practical concern is content: anything that appears only in later frames goes unused, so export the frame that matters and send it as a still image.